**Worked Example: Reading the CB Insights Tool List by Role**

The CB Insights plugin for Claude is built for people who work with private companies, and its marketplace listing singles out three roles. The listing also names 15 tools. This exercise sorts those names by the role whose question they seem closest to. The pairing is an illustration based only on the names, not an assignment made by the listing.

A corporate strategist seeking acquisition targets would notice `get_company_acquisitions`, `get_company_exits`, `get_company_revenue` and `get_company_competitors`.

A VC, or venture capital investor, screening deal flow would look toward `get_company_funding`, `get_company_investors`, `get_company_investments` and `get_company_outlook`.

A business development team hunting for new partners would find related words in `get_company_relationships`, `get_company_markets`, `get_company_news` and `get_company_profile`.

Those three sets of four account for all 12 tools that share the `get_company_` prefix. Three tools remain outside that family, and their names point to no single role: `company_advanced_search`, `api_chatcbi` and `api_rag`. Adding them to the 12 brings the count to the full 15.

As a check on recall, the twelve words that follow `get_company_` can be recited alphabetically: acquisitions, competitors, exits, funding, investments, investors, markets, news, outlook, profile, relationships and revenue.